Predicting the order of JSON fields from Claude Opus 4.6 starts with the schema's own listing, which this model follows for required and optional properties alike. It can pass over an optional property and can't return to it after writing a later one. The order stated in the Claude API's general "Property ordering" rules for structured outputs is for models later than Claude 5.5, as is the note on citations with web search. Neither describes Claude Mythos Preview or models with a version of 5.5 or lower.